**Picking a platform: does the sealed-data window change?**

*We could run Enterprise Frontier Safeguards on any of three platforms and haven't decided yet. I assumed each cloud sets its own limit for how long the encrypted prompts are held. Which one is shortest?*

All three state the same limit. Enterprise Frontier Safeguards (EFS), which is in beta, gives Sealed Safety Data a retention period of up to 28 days after you send the request. That figure applies on Claude Platform, on Claude Platform on AWS, and on Claude Models on Google Cloud (Anthropic managed).

Sealed Safety Data is the prompts, responses, and model reasoning, encrypted in Anthropic's format, that EFS requires you to keep in storage you own. How expired data gets deleted depends on your bucket type, but the stated retention period is the same everywhere.